**Q: I kicked off a fork in Claude Code, saw a row under my prompt, and later the row was gone. Did I lose the work?**

If the fork (a subagent that inherits your conversation) finished successfully, no. Claude Code removes a fork's row on success, and the result arrives as a message in your main conversation, so look there.

The area you saw is the panel below the prompt input. It shows one row for the main session and one for each fork, and forks run in the background while you keep working.

Rows for forks that failed, or that you stopped, are handled differently. Claude Code keeps them for 30 seconds, the same as it does for any other background subagent.